**Q: Got a 400 from `user.interrupt` in Claude Managed Agents. The same call on another finished thread went through quietly. Why the difference?**

Check whether the first thread was terminated. In the Managed Agents beta, an interrupt whose `session_thread_id` names a terminated session thread returns a 400 error.

"Finished" can also mean idle, and that state is treated differently. When a child thread (any thread other than the primary one) is idle with the stop reason `end_turn` or `budget_reached`, the interrupt is a no-op: nothing changes. That would explain the quiet call.

| State of the named thread | Result of `user.interrupt` |
| --- | --- |
| Terminated | 400 error |
| Child, idle with `end_turn` | No effect |
| Child, idle with `budget_reached` | No effect |

Reading the thread's `status` from the thread list before interrupting shows you which threads are still `running`.